Suppose a product manager asks an analytics agent for numbers on a feature, then adds, "So should we cut it? And can you patch the code?" The person configuring that agent has to decide how far it should go.

Anthropic's warehouse skill skeleton, the instruction-file outline in its June 3, 2026 article "How Anthropic enables self-service data analytics with Claude," sets both a role and a limit. It tells Claude to act as a Data Analyst, providing strategic insights and data-driven recommendations while seeking guidance along the way. For decisions listed as out of scope, such as certain product areas, the instruction is narrower: surface data only, state "decision is [owning team]'s call", take no position and author no code fixes. If the feature falls in such an area, the manager is meant to get the figures and the name of the deciding team.